Digests, indexes and standing reports are useful only while they are up to date. A team can have Claude maintain one in a workspace channel by refreshing the existing output in place as time passes, with no one needing to request each update. In Claude Tag this is the output form described as something Claude keeps current.